The Claude Enterprise Analytics API reports unified Claude activity for each member, where unified Claude is the experience that brings chat and Claude Cowork together. The activity comes in two parts. One part is chat. The other is sessions, which cover the cloud sessions where agentic work runs and the Cowork desktop app. With this data an admin sees how each member's activity divides between the two and how the balance shifts over time. Only the organization's Primary Owner can turn the API on and create the key.